**Refreshing user variables in a Zoom Virtual Agent web page**

When user variables need refreshing in a web integration of Zoom Virtual Agent, the method to use is `updateUserContext()`. Not every integration has to do this: the lifecycle written up in the Zoom plugin's virtual-agent skill treats the refresh as optional and places it after the control calls, which are `open`, `close`, `show`, `hide` and `endChat`. The Zoom plugin is a partner-built plugin for Claude.